**Q: We use Poetry. Which dependency edits go with moving `anthropic` from 0.x to 1.x?**

Three edits cover the packaging side of the `anthropic` Python SDK 1.x upgrade:

- Move the `anthropic` requirement to 1.x, written in the pin style that the project already uses, and regenerate the lockfile (`poetry.lock` in your case).
- Add `httpx2>=2.0` if your own code imports `httpx2`, the fork of `httpx` that 1.x uses for HTTP.
- Drop `httpx-aiohttp` from the dependencies, and remove it from existing environments with `pip uninstall httpx-aiohttp`.

Before you write the pin, run `pip index versions anthropic` to confirm that a 1.x release is published, and use the newest one listed. Once it is installed, this command confirms that both packages import:

```bash
python -c "import anthropic, httpx2; print(anthropic.__version__)"
```